**What's actually in the summarization folder of Anthropic's claude-cookbooks repo?**

The `capabilities/summarization` folder of the claude-cookbooks GitHub repository holds a guide titled "Summarization with Claude." It explores Claude's ability to summarize and synthesize information from multiple sources using various techniques. The folder has three parts. The notebook `guide.ipynb` is the main tutorial. The `data/` folder holds the data files used for examples and testing. The `evaluation/` folder holds evaluation scripts that run on Promptfoo, an evaluation tool. Instructions for running those evaluations are in `evaluation/README.md`.